During month-end, a café owner is shown a supplier charge with no receipt. The paper is somewhere in the back office, so he tells Claude to move on. He worries that the charge will drop out of sight once the books are closed.

In Anthropic's Small Business plugin, the close-month skill has the owner triage every flagged item, such as an uncategorized transaction, a suspicious duplicate or a missing receipt, or explicitly skip it before the later steps run. Skipping an item does not count as resolving it. The skill instructs Claude to finish with a one-paragraph recap, and anything that was skipped rather than resolved is listed there so the owner can come back to it. The supplier charge therefore appears in the recap, and the café owner has a written reminder when he finds the receipt.